A developer adapting tools for a private equity firm opens the short file behind the command that makes skills from PowerPoint templates and wonders where the detailed procedure is kept. The ppt-template command, in the financial-analysis plugin of Anthropic's anthropics/financial-services repository, delegates that detail to a separate skill named ppt-template-creator. Its second step tells Claude to load the full skill instructions this way:

```
skill: "ppt-template-creator"
```

Once those instructions are loaded, the command has Claude follow the workflow in that skill to analyze the user's template and generate a new skill from it. Two skills are therefore involved: ppt-template-creator does the building, and the new PPT template skill is what gets built. The developer should read ppt-template-creator to see the full instructions.